**Error mode is on. One request dropped from Claude Fable 5.1 to an older model and also changed the system prompt. No 400, just `model_binding_mismatch`. Bug?**

That is expected, and it comes from the order of the preserved-thinking checks on the Claude API. First comes the model check, which decides whether the current model can read a `thinking` block given which model produced it. The prefix check, which looks for changes to the content before the block, runs only afterwards. A block that the older model cannot read is dropped at the first step and never judged at the second. A request that switches down to such a model and edits earlier content therefore reports `model_binding_mismatch` alone, even with `prefix_mismatch_behavior` set to `"error"`.